Some captions in a photo-archive tool end abruptly, such as "The crowd gathered outside the sta". The developer had lowered a number in the Claude API request to stop rambling output and speed things up.

That number is `max_tokens`, a hard limit on the length of the generated response. When the response reaches it, the API cuts the text off, perhaps mid-sentence or mid-word. It does prevent overly long outputs, but it is a blunt technique that might require post-processing, for instance discarding an unfinished final sentence.

The parameter is usually most appropriate for multiple-choice or short-answer responses where the answer comes right at the beginning. Picking a photo's decade from a list fits that pattern. For captions that must end cleanly, the developer can raise `max_tokens` and ask in the prompt for a set number of sentences.